**Where do I edit my own name in my Claude account?**

*New here. My company added me to its Claude Team plan, and I'd like my account to show the name I actually go by. Is that something I can do myself?*

Yes, and in fact you're the only person who can do it, since members of Claude Team and Enterprise plans can't change another user's name for them. The steps are short:

1. Log in to your Claude account.
2. Go to Settings > General.
3. Edit the "Full name" field.
4. Click "Save changes."

The field you want is labeled "Full name," and the last step is clicking "Save changes."